icd10-cm and procedure-coding are the two medical coding skills in the Claude for Healthcare plugin. The icd10-cm skill extracts billable ICD-10-CM diagnosis codes from a clinical note. The procedure-coding skill assigns CPT and HCPCS Level II procedure codes from clinical documentation. The anthropics/healthcare README describes each of them as working "the way a professional coder builds the claim."